Image content and audio content share one layout in Model Context Protocol (MCP) tool results under specification version 2026-07-28. Each item names its kind in `type`, carries base64-encoded data in `data`, and gives the media format in `mimeType`. Both belong in the result's `content` field, where they can sit beside items of other types.

```json
{ "type": "image", "data": "base64-encoded-data", "mimeType": "image/png" }
```

```json
{ "type": "audio", "data": "base64-encoded-audio-data", "mimeType": "audio/wav" }
```